**A date range that starts at local midnight**

Omar works several hours behind UTC and wants October's cost measured by his office's clock, so his script converts local midnight into `2026-10-01T04:00:00Z`. The response is a 400 error with the code `whole_days_only`.

His key is a tenant usage key, a beta feature of Claude for Government for reading usage and estimated cost across a tenant's organizations through the Analytics API. These keys read whole UTC days. Omar needs to set `starting_at`, and `ending_at` if he sends it, to midnight UTC, and to leave out `time_bucket_width` or set it to `1d`:

```http
GET https://<claude-for-government-host>/gateway-api/v1/organizations/analytics/cost?starting_at=2026-10-01T00:00:00Z&ending_at=2026-11-01T00:00:00Z&time_bucket_width=1d
x-api-key: <your-tenant-usage-key>
anthropic-beta: analytics-usage-cost-2026-08-24
```

For figures by hour, he would use an organization's key, which belongs to a single organization, in place of the tenant usage key.